A travel agency's only developer, Mei, has an assistant running on Claude with Amazon Bedrock. When an agent asks about the weather in Lisbon and the hotel availability in Porto, she wants both of her functions requested together. So far she has tried splitting the question herself and stitching the answers back together.

A batch tool fits better. It is a tool that Mei writes herself, with the purpose of invoking multiple other tools simultaneously. Claude can natively request several tools in one message, but some versions use that ability less than developers wish. Implementing a batch tool greatly increases the chances of multiple tool calls in a single message, though it is not a guarantee.

Mei adds a tool specification named `batch_tool`, described as "Invoke multiple other tool calls simultaneously", which takes an `invocations` array of tool names and arguments. She also writes a function that runs each invocation and collects the results.